**A one-field `elicitation/create` request in MCP form mode**

`elicitation/create` with `"mode": "form"` asks the user for structured data through the client in the Model Context Protocol (MCP), specification 2026-07-28. The `message` explains why the input is needed, and `requestedSchema` defines the shape of the reply. This request asks for a GitHub username as one required string:

```json
{
  "method": "elicitation/create",
  "params": {
    "mode": "form",
    "message": "Please provide your GitHub username",
    "requestedSchema": {
      "type": "object",
      "properties": {
        "name": {
          "type": "string"
        }
      },
      "required": ["name"]
    }
  }
}
```

When the user submits a value, the client returns:

```json
{
  "action": "accept",
  "content": {
    "name": "octocat"
  }
}
```